**Support thread: "My advisor results disappeared after moving to Managed Agents"**

> We used the `advisor_20260301` server tool on the Messages API and parsed `advisor_tool_result` blocks. Now our agent runs on Claude Managed Agents (beta) with `claude-opus-5-6` as the advisor. We get no result blocks and no tool calls. Is it being consulted at all?

**Reply.** It may well be. An advisor is the model that your session's primary thread consults mid-turn, and Managed Agents reports those consultations differently from the Messages API.

Your parser finds nothing because this surface delivers advice through thread events, with no `advisor_tool_result` blocks. Tool calls are also the wrong signal: a consultation emits no `agent.tool_use` event and no `agent.thread_message_sent` event.

Search the session stream for the name `anthropic.advisor`. For each consultation the platform spawns a thread with that name, and the thread terminates itself when it is done. You will find the name in two different fields:

| Event | Field holding `anthropic.advisor` |
|---|---|
| Lifecycle events such as `session.thread_created` and `session.thread_status_running` | `agent_name` |
| `agent.thread_message_received`, which brings the advice to the primary thread | `from_agent_name` |

Once you find the delivery, its content will not be text. Claude Opus 5.6, the default advisor choice, is a redacted advisor, so your client receives `[{"type": "redacted"}]`. Your agent still reads the advice on the server side.

Review your configuration code too. The Managed Agents `advisor` member has no `max_uses`, `max_tokens` or `caching` field, so any of those settings from your Messages API tool definition have no counterpart here and should be dropped.